An internal tools developer at a publishing house is compiling an inventory of the stores that hold credentials for the company's agents. For each one he wants its identifier, when it was made, when it last changed, and whether it has been archived.

The `anthropic_beta_vault` resource in the Anthropic Terraform provider (public beta) exposes this information through four read-only attributes, all of type String. He reads them and does not set them in the configuration.

- `id` is the unique ID of the vault, in the form `vlt_...`.
- `created_at` is a timestamp in RFC 3339 format.
- `updated_at` is also a timestamp in RFC 3339 format.
- `archived_at` records when the vault was archived.

For the archive column he checks `archived_at`, which is null if the vault is not archived.